**I'd love two tabs inside my Claude Code mod's pane, switchable with 1 and 2. What's the way to build that?**

Make them from `Button` elements in a row. Track the open tab in a module-level variable (`let tab = 'one'`), dim the inactive button, and draw the open tab's content beneath. In the pane's `ui.render` hook:

```javascript
const { Box, Text, Button } = $.ui.resolve(e)
const tabButton = (name, label, hotkey) =>
  Button({
    key: 'tab-' + name, label, hotkey,
    plain: true,
    dimColor: tab !== name,
    onPress: () => { tab = name; $.ui.invalidate('ui.render') },
  })
return Box({
  flexDirection: 'column',
  children: [
    Box({
      flexDirection: 'row',
      columnGap: 3,
      children: [tabButton('one', 'One', '1'), tabButton('two', 'Two', '2')],
    }),
    Text({ children: ['Open tab: ' + tab] }),
  ],
})
```

The top of the pane reads `1: One` and `2: Two`.